**Q: Steps for the "efficiency-first" way of picking a Claude model?**

Efficiency-first means you begin with a faster, more cost-effective model and move up only when testing shows you must. There are four steps:

1. Build your first implementation on a model such as Claude Haiku 5.5.
2. Test your use case thoroughly.
3. Evaluate whether the performance meets your requirements.
4. Upgrade only if necessary, and only for specific capability gaps.

The last step sets the bar for changing models. You should be able to name the capability that's missing. If Claude Haiku 5.5 meets your requirements in testing, you stay on it. For many applications this is the optimal way to start.